Invoking `/command-name` in Claude Code turns the content of that slash command's Markdown file into Claude's instructions. For this reason the command-development skill in Anthropic's plugin-dev plugin says that commands are written for agent consumption, as directives to Claude and not as messages to the user. Its correct example is:

```markdown
Review this code for security vulnerabilities including:

- SQL injection
- XSS attacks
- Authentication issues

Provide specific line numbers and severity ratings.
```

The skill tells authors to always use this approach.